**I assumed there'd be a dedicated "schedule my pulse" command in the small-business plugin, and that Claude would keep nudging me to set it up. Is that how it works?**

Neither assumption matches how the business-pulse skill in Anthropic's small-business plugin is written. That skill, which produces a one-page business snapshot, states that "Scheduling is a property of this skill, not a reason for a separate command." Its Monday and Friday presets belong to the skill itself.

On nudging, the skill tells Claude to offer a recurring cadence once, and to time that offer after a pulse the owner found useful. It also tells Claude not to ask twice, so repeated prompts to set up a schedule would go against the skill's instructions.